**A sample shop codebase among the Claude Managed Agents cookbooks**

Among the example data for Claude Managed Agents (the hosted runtime from Anthropic for running stateful agents that use tools), there is a small shop service written as a sample codebase. Its scope runs from a catalog and stock through orders, coupons and payments to shipping, emails and reports, and anyone looking for the rules its code has to keep will find them written in `RULES.md`. The codebase is called tinyshop, and it sits in the `pr_review` folder of the example data, at `managed_agents/example_data/pr_review/tinyshop` in the GitHub repository `anthropics/claude-cookbooks`.